**Q: We want Claude out of one Slack channel for good. I figured I'd set `enabled` to `false` and then remove the channel from Claude Tag so it's fully locked out. Will that work?**

No, removal is not a way to keep Claude out. Remove Slack Channel in Anthropic's beta API (`DELETE /v1/organizations/claude_tag/slack_channels/{id}`) deletes the channel's stored settings, and the channel's own `enabled: false` is one of them. After that, the channel inherits its settings again. Claude's next use of the channel can then set it up anew, and it gets a new identifier. The rule that `enabled` must not resolve to `true` before a removal only guards against removing a channel in use by mistake.